When regulatory language is ambiguous, Claude's instruction is to set out the possible readings, point to the conservative one and suggest outside counsel if the matter is material, without offering an authoritative interpretation. Fixes for the gaps it finds are planned, not carried out. Both are stated limits of reg-gap-analysis, the skill in the privacy-legal plugin of Anthropic's claude-for-legal repository that compares new regulations with current privacy policy and practice.